The job of the Claude Tag API divides into two areas. One is settings: changing and auditing how Claude Tag is configured for Slack channels and workspaces. The other is access: controlling what Claude can reach in those channels and workspaces. Claude Tag itself is the feature being managed. It makes Claude a teammate in Slack, so a person mentions Claude in a channel and gets an answer in the thread. The API is in beta and open only to Claude Enterprise organizations.